A nightly reporting job at a publishing house is being retired. Tomasz, the administrator, knows the ID of the machine account that the job used and the ID of the workspace where it ran. His Rust cleanup script has to look at that one entry, perhaps change it, and finally take it out of the workspace.

The Anthropic Rust SDK has methods for a single service account in a workspace on `client.organization().workspaces().service_accounts()`. All three use `/v1/organizations/workspaces/{workspace_id}/service_accounts/{service_account_id}`:

- `retrieve(ServiceAccountRetrieveParams)` sends `GET` and returns `ServiceAccountWorkspaceMember`.
- `update(ServiceAccountUpdateParams)` sends `POST` and also returns `ServiceAccountWorkspaceMember`.
- `remove(ServiceAccountRemoveParams)` sends `DELETE` and returns a different type, `ServiceAccountRemoveResponse`.

Tomasz's script therefore handles two result types: one for reading or changing the entry and another for removing it.

```rust
// params: ServiceAccountRemoveParams -> ServiceAccountRemoveResponse
client.organization().workspaces().service_accounts().remove(params).await
```